**Which task-notification data can be missing (TypeScript Agent SDK)**

Code that logs finished background tasks can rely on six values being present: `task_id`, `status`, `output_file`, `summary`, `uuid` and `session_id`. It has to guard the rest, which are `run_id`, `tool_use_id`, `reason`, `task_type`, `ambient`, `duration_ms`, `resource_links` and `usage`. When `usage` is present, it holds three numbers: `total_tokens`, `tool_uses` and `duration_ms`. This split between required and optional fields belongs to `SDKTaskNotificationMessage` in the TypeScript Agent SDK.

```typescript
function logTask(message: SDKTaskNotificationMessage) {
  console.log(message.task_id, message.summary, message.output_file);
  if (message.usage) {
    console.log(message.usage.total_tokens, message.usage.tool_uses);
  }
}
```